Function parameter ordering errors, copy-paste mistakes, security vulnerabilities, logic inconsistencies and best practice violations are the examples that an Anthropic customer case study gives of issues one AI code reviewer addresses. They reflect a focus on objective bugs over subjective suggestions. The reviewer with this focus is the Claude-powered one in Graphite's developer platform.